**Does an unusual stop still produce a usage event?**

*I've assumed that Claude Managed Agents sends `session.usage` only when the agent finishes its work normally, so my handler skips accounting for every other stop reason. Correct?*

That assumption will drop data. A session emits `session.usage`, its cumulative usage snapshot, immediately before it goes idle, and it does so whatever the stop reason is. A second trigger exists as well: when a thread pauses because the session has reached its budget (the spend cap set on the session), the session emits one then. Both cases are idle transitions. No timer drives the event, so a long stretch of work between transitions won't deliver periodic updates. Have your handler record the snapshot whenever the event arrives on the stream. Managed Agents is currently in beta.